The hiring-screener skill in Anthropic's Small Business plugin tells Claude to name every recipient in the list of candidate messages awaiting the owner's approval, including the people being declined. It calls a bare count of 31 unauditable. The whole point of the approval step, the skill says, is that the owner can spot a name that is in the wrong group. It notes that a misdirected rejection cannot be recalled.